**Where do I switch on server-side fallback for Claude Managed Agents? I can't find the setting.**

You won't find one, because server-side fallback exists only on the Messages API. The feature, in beta under `server-side-fallback-2026-07-01`, retries a refused Messages request on another Claude model when you set the `fallbacks` field. Managed Agents doesn't offer that retry. If a safety classifier declines a turn in Managed Agents, you handle the refused turn separately, following Claude Platform's Refusals and fallback guidance. An app that uses both products therefore needs two plans: `fallbacks` can cover its direct Messages API calls on supported models such as `claude-opus-5-5`, and its Managed Agents code needs its own handling for refusals.